**`create` and `create_stream` on `client.messages()` (Anthropic Rust SDK)**

`client.messages().create` sends a request to `POST /v1/messages` and, once awaited, returns a complete `Message`. Its sibling `client.messages().create_stream` targets that same endpoint but returns an `EventStream<MessageStreamEvent>`, a stream of message events. Both methods in the Anthropic Rust SDK accept `MessageCreateParams`, so the method name alone decides whether the reply arrives whole or as a stream.

```rust
// params: MessageCreateParams
client.messages().create(params).await        // Message
client.messages().create_stream(params).await // EventStream<MessageStreamEvent>
```